Keeping a legal department consistent across contract review, drafting, and research depends on its institutional knowledge, such as preferred language, risk tolerance, approved positions, and internal guidance, being present in the work. A Claude-powered platform embeds that knowledge in governed workflows for regulatory research, contract review, and internal legal guidance, favoring dependable operational results over open-ended model interaction even though it runs on agentic infrastructure. The platform is GC AI.